**Q: claude-code-playground: any check before Claude commits?**

Yes. In Anthropic's GitHub repository anthropics/claude-code-playground, the `CLAUDE.md` instructions tell Claude to run a pre-flight scan before committing. The scan belongs to the private repository, and the instruction reads: "Run the private repository's pre-flight scan before committing and fix anything it reports." The rule has two parts. The scan comes ahead of the commit, and running it is not sufficient by itself, because whatever it reports has to be fixed as well. The wording makes no exception for minor findings.